Dev, a mobile engineer at a travel company, already has a Zoom virtual agent loading inside his iOS app's webview. Two jobs remain: handling the callbacks that reach the app, and deciding what happens when a customer taps a link to an outside site. He wonders whether both belong in one place.

The iOS WKWebView lifecycle in the virtual-agent skill of the Zoom plugin for Claude puts them in separate places. Step five processes callbacks in this method:

```
userContentController:didReceiveScriptMessage:
```

Step six routes navigation and external links in the WKNavigation delegate callbacks.

Dev writes his callback processing in `userContentController:didReceiveScriptMessage:` and puts the logic for tapped outside links in the WKNavigation delegate callbacks. Both steps follow the one where the webview controller is pushed or presented with the campaign URL.